**Claude in Chrome: Claude can't see the webpage**

Claude in Chrome, the Claude extension for the Chrome browser, sometimes can't see the page that is open. Three checks address this: refresh the page, make sure the extension is enabled, and confirm that permission has been granted for the current site. Load time can matter too, because some sites with heavy JavaScript need a moment to finish loading.